**How many tools does the OpenAlex connector give Claude, and what are they called?**

The OpenAlex connector for Claude lists 14 tools in its Claude marketplace entry. In alphabetical order, the names are:

```
analyze_works
claim_author_profile
find_candidate_works
get_entity
get_my_account
get_work
group_works
list_citations
list_my_curations
read_docs
resolve_references
search_entities
search_works
submit_curations
```

These tools belong to the connector that lets Claude work with OpenAlex, a free, open index of scholarly research. According to the listing, the connector as a whole handles literature search, citation tracing, bibliography checking and profiles of an institution's, funder's or topic's output.